# Planning Memo: One Conversation, Two Client Versions

Our tutoring app lets a student start a session on a laptop and continue it on a phone that runs an older release. It calls Claude Fable 5.2 through the Claude API, where preserved thinking requires the `system` prompt, `tools` and prior messages to match what each `thinking` block was produced under. Today each client renders its own prompt, so switching devices breaks that match.

**Proposal.** The client that opens a conversation renders the prompt and stores it. Every other client, release and server process sends the stored bytes, whatever its own template would produce.

```python
def prefix(conversation, render_prompt, build_tools):
    if "system" not in conversation:
        conversation["system"] = render_prompt()
        conversation["tools"] = build_tools()
    return conversation["system"], conversation["tools"]
```

**Tools.** We have four, and the list is fixed. `build_tools` produces all four before the first request, and the array is replayed as sent. The graphing tool is sometimes slow to come up, so it gets `defer_loading: true`. At least one tool stays non-deferred from the start, since deferring all of them can get a 400. Pre-declaring like this works for us because our requests don't include the tool search tool, which can find and call deferred tools.

**Re-rendering.** The stored prompt is replaced only for a new conversation, a reset the student asks for, or a request after compaction that sends no thinking blocks. Each case writes a log entry naming the boundary.

**Rollout risk.** This fix changes `system` and `tools`, so applying it to live sessions would itself be an edit. Apart from some exceptions, running conversations keep `system`, `tools` and the opening message from their last successful request. We seed their stored values from that request and apply the new layout to new sessions.